# A per-target settings table for fast mode, in Python

Fast mode is a separately priced speed option, and the way to request it for Claude Fable 5.2 depends on the target. A lookup table keeps the differences in one place.

```python
FAST = {
    "claude_api":               {"model": "claude-fable-5-2", "speed": "fast"},
    "claude_api_mythos":        {"model": "claude-mythos-5-2", "speed": "fast"},
    "google_anthropic_managed": {"speed": "fast"},
    "google_google_managed":    {"speed": "fast"},
    "foundry_anthropic_hosted": {},  # use the claude-fable-5-2-fast deployment
    "managed_agents":           {},  # speed must be removed
}
```

**Claude API rows.** Messages API requests for Claude Fable 5.2 need no beta header for fast mode, and neither do those for Claude Mythos 5.2. Claude Opus 5 differs, since its fast mode is a research preview that uses `fast-mode-2026-02-01`. A Claude Fable 5.2 request that still carries the header continues to work.

**Google Cloud rows.** Both variants of Claude Models on Google Cloud, Anthropic managed and Google managed, take `speed: "fast"` for Claude Fable 5.2. On the Google managed variant, Google Cloud sets the prices.

**Foundry row.** Claude in Microsoft Foundry offers fast mode for deployments hosted on Anthropic, through its own model ID. Requests go to a `claude-fable-5-2-fast` deployment and omit `speed`.

**Managed Agents row.** Claude Managed Agents configurations moving to Claude Fable 5.2 or Claude Mythos 5.2 must drop `speed: "fast"`. The same applies to any target where the "Availability of fast mode" list omits the new model.

**Cost.** Claude Fable 5.2 fast mode bills $16 USD per million input tokens and $80 USD per million output tokens, double its standard $8 and $40. Claude Mythos 5.2 fast mode matches $16 and $80 on the Claude API. Claude Opus 5 goes from $5 and $25 to $10 and $50.